**We upgraded our self-hosted Claude Managed Agents deployment and the upgrade died partway through. Should I roll back right away?**

Not yet. A rollback takes you from the new release back to the old release, meaning the one you ran before upgrading. It's intended for the case where the upgrade caused a problem that you can't fix. A failed upgrade is a different situation: troubleshoot the upgrade first, since you may be able to get it to complete. If you reach a problem that you have no way to fix, that is when returning to the previous release of self-hosted Claude Managed Agents makes sense.